An orchestrator is a frontier Claude model that plans a job and passes the bulk of it to cheaper worker models. It buys something only when there are many independent pieces to hand off, ideally too many for one context window. On work larger than any context window, Anthropic measured about half the cost of the frontier model solo, with a lower score. On routine search work it served as tail insurance, at about half the average cost and less still at the expensive tail, but the result reversed on the harder full set.